**Our automation retries on 503. One delete of an RBAC group's Claude Code settings hit a 503, and the retry came back 404 with `rbac_group_managed_settings_not_found`. Should we log that as a failure?**

Treat it as done: the settings are gone. With the Claude Code Managed Settings API (beta, Claude Enterprise organizations only), a write that returns `503` may still have applied. The code `rbac_group_managed_settings_not_found` says the RBAC Group has no Claude Code managed settings, so seeing it on the retry of `DELETE /v1/organizations/claude_code/managed_settings/rbac_groups/{rbac_group_id}` confirms the state you wanted. Match on `error.details.error_code`, since a missing beta header or an organization outside the beta returns `404` too.